**Nothing changed in our deploy, yet every Claude API call began failing overnight with a 401. Could the credential itself have timed out?**

Yes, that's one possible cause. A Developer API key, the secret you create in the Claude Console and send with each request, can carry an expiration. Once that moment passes, requests made with the key return a 401 `authentication_error`. Check the API keys table in the Console, which shows each key's expiration. If the key has expired, create a new one and put it where your deploy reads it, such as the `ANTHROPIC_API_KEY` environment variable that the SDK and the CLI use. The old key can't be turned back on, and deleting it is the only action left for it.